Inference hooks setup in a Claude Enterprise organization has several parts. You allow Inference hooks for the organization, then set up and test the AI security server, the HTTPS service that returns allow or deny verdicts. You also choose what to check and how failures are handled, and you enforce verdicts. The configuration requires the `organization:manage` permission in claude.ai, held only by the Owner and Primary owner roles.